**Can I trust the Inference hooks health panel?**

*Yesterday it showed lots of failures and no breaker trip. Today it shows all zeros. Does zero mean our AI security server is fine?*

Zero doesn't prove that. The endpoint health panel for Inference hooks in Claude Enterprise is best-effort. When Anthropic can't read the counters, the panel displays zero failures and an empty error list, with no error of its own, so that situation looks the same as a healthy server.

Yesterday's reading is consistent too. **Failures per minute** includes every failure, among them network and DNS errors, which never trip the circuit breaker that stops enforcement after sustained server failures. The rate can therefore run high while **Circuit breaker tripped** remains empty.